A timeout and a blocked workflow are the stated results when a Claude Code hook takes 2 minutes to finish. The example of what to avoid is a script that pauses for 120 seconds:

```bash
sleep 120
```

This warning comes from `references/advanced.md` in the hook-development skill of Anthropic's plugin-dev plugin, which files the case among its common pitfalls under the heading Long-Running Hooks.